**Q: I like strong typing, so I planned a Rust enum for Claude's content blocks in my MCP client. Surely that beats untyped JSON?**

For assistant turns, a narrower type is a risk. The Rust client in the Model Context Protocol (MCP) client tutorial, which uses `claude-haiku-5-5` through the Messages API, stores blocks raw on purpose:

```rust
#[derive(Serialize, Clone)]
struct Message {
    role: &'static str,
    content: Vec<Value>,
}
```

Each assistant turn is fed straight back on the following request, and the blocks that `claude-haiku-5-5` sent must return unchanged. That includes any thinking block and its `signature`. Deserializing into an enum and serializing again would drop whatever your type does not model. A `Vec` of `serde_json::Value` preserves everything, so the turn reaches the API intact.